"Plan a multi-file change before touching code" is a prompt in the Claude Code prompt library for getting a plan first and edits later. It combines a request for a plan with an instruction to name the affected files and leave them unedited:

```text
plan how to refactor the payment module to support multiple currencies. list the files you would change, but don't edit anything yet
```

Replace the module and the goal with your own, and keep the closing instruction.